**Q: If my unattended Claude Code run hits my plan's weekly limit with the retry watchdog on, I don't want it waiting days for the reset. Can it bail out instead?**

Set `CLAUDE_CODE_RETRY_WATCHDOG_MAX_USAGE_LIMIT_WAIT_MS` (v2.1.301 or later). With `CLAUDE_CODE_RETRY_WATCHDOG` set, it is the longest time in milliseconds one request waits for a plan usage limit, such as the session or weekly limit, to reset. There is no cap by default.

```bash
export CLAUDE_CODE_RETRY_WATCHDOG=1
export CLAUDE_CODE_RETRY_WATCHDOG_MAX_USAGE_LIMIT_WAIT_MS=3600000
```

With this one-hour cap, a request fails at once when the reset is more than an hour away. The exception is when usage credits have room or the API couldn't check them. Then the request is retried, and it fails if the hour passes before it succeeds.